An admin screen written in C# might fill a dropdown with Claude model IDs and then load the one that was picked. Collecting the IDs means awaiting the list call and iterating asynchronously over `Paginate()` on the returned page. Loading a single model means passing its ID to `Retrieve`:

```csharp
var ids = new List<string>();
var page = await client.Models.List();
await foreach (var m in page.Paginate())
{
    ids.Add(m.ID);
}
var chosen = await client.Models.Retrieve("claude-opus-5-6");
```

Both operations belong to the Models API, which the Anthropic C# SDK exposes as `client.Models`.